When a Claude Enterprise organization requests per-skill usage from the Claude API, the example call authenticates by placing the word `Bearer` before the API key and sends the version value `2026-10-21`. The key, which needs the `read:analytics` scope, travels in the `Authorization` header, while the date goes in the `anthropic-version` header:

```bash
curl https://api.anthropic.com/v1/organizations/analytics/skills \
    -H 'anthropic-version: 2026-10-21' \
    -H "Authorization: Bearer $ANTHROPIC_API_KEY"
```

That request targets the Get Skill Usage endpoint.